Dr. Okafor, a lab researcher, checks every Monday whether her Claude plugins have new versions, expecting a prompt she has to approve. None ever appears, and she wonders whether she is stuck on old releases.

No approval prompt exists for her to wait on. Plugins installed from a marketplace or from Anthropic's directory update from their source. Once a new version syncs from that source, it reaches her account automatically, with nothing for her to accept.

One wrinkle applies to the Claude Science plugins. If an update to one of them adds a website, she still receives the update, but the newly added site may not work until it's allowed. So if a Claude Science plugin fails on a site that an update just introduced, that site may need allowing first.